Reusing a matter name is caught at creation time in Anthropic's claude-for-legal product-legal plugin. When a user runs `/product-legal:matter-workspace new <slug>`, Claude is told to look in both `matters/` and `matters/_archived/` and to request another name if it finds a match. Where the same name does end up on an active and an archived matter, the archived one is kept under `_archived/<slug>/`. The `matter-workspace` skill calls these names slugs and requires lowercase with hyphens, as in `zenith-renewal`.